**Catching up on a cloud session from VS Code**

*Q: I opened one of my Claude Code cloud sessions in VS Code this morning, didn't type anything, and it has moved on since. How do I get the newer messages? Also, my Cloud list is long and I mostly remember sessions by branch.*

A: Use the "teleport again" link. Claude Code 2.1.359 (January 5, 2027) added it in VS Code, and it gets the latest messages of a cloud session that you opened but haven't continued locally, which matches your case. That release also added two things to the Cloud list in VS Code: search by branch, which helps with your long list, and an "Open on claude.ai" button.